A community gardening forum flags each new post as a question, a sale or an announcement, using Claude Sonnet 5.5 from a Python service. The job was built and tested with Claude answering immediately, and the volunteer who maintains it wants to keep it that way until she can retest.

On Claude Sonnet 5.5, up-front thinking is turned off in the Messages API with the type `"between_tools"`, at `high` effort or lower. A request with no tools, like this one, returns only text.

```python
client = anthropic.Anthropic()

prompt = (
    "Label this post as question, sale, or announcement. "
    "Reply with the label only: Spare tomato seedlings, two dollars each."
)

response = client.messages.create(
    model="claude-sonnet-5-5",
    max_tokens=1024,
    thinking={"type": "between_tools"},
    messages=[{"role": "user", "content": prompt}],
)

for block in response.content:
    if block.type == "text":
        print(block.text)
```

The loop reads the blocks in `response.content` whose `type` is `"text"`.